**Federated connections and session types in Claude Tag**

Federated connections in Claude Tag, a group that includes AWS role connections, function only in agent sessions. A Slack channel is an example of an agent session. A direct message with `@Claude` is an example of the other kind, a personal session, which runs under a person's own account. Testing an AWS role from a personal session won't work, so run the test from a new thread in a channel where the connection applies.